If a CI job running Claude Code doesn't pick up the policies an Owner set in claude.ai Admin Settings, check which credential it uses. Server-managed settings follow the organization that owns the session's credential. A Team or Enterprise organization on claude.ai and an organization in the Claude Console (platform.claude.com) are two different organizations, even within one company. A job that authenticates with a Claude Console API key is tied to the Console organization, so the claude.ai settings aren't delivered to it.